**Questions and Answers on Anthropic's Mercado Libre Case Study**

*What problem was Mercado Libre trying to solve?*
It wanted to ship faster. The company, which Anthropic's case study calls Latin America's leading e-commerce and financial technology company, active in 18 countries, had 40,000 microservices to maintain. Rolling out Claude Code across engineering was meant to move version migrations, dependency patches and test coverage onto Claude.

*Did managers' work change?*
Yes. As Claude-written code grew, the development team was reshaped and 30% of managerial roles were writing code again. The case study also quotes Mercado Libre saying that AI productivity gains returned its most senior engineers to building code rather than only reviewing it.

*Does Claude explain financial results on its own?*
Claude produces the first explanation of why results moved, drawing on its grounding in Mercado Libre's business context. The business and finance teams then validate that explanation.

*How many employees had Claude Cowork?*
Claude Cowork is the product Mercado Libre's non-engineering teams adopted. A quote in the case study puts its reach at 31,000 employees and calls it "one of the largest enterprise deployments globally."

*What plan does the case study page list?*
It lists Claude Enterprise, with security, compliance and admin controls for a whole team. The price shown is US$20 plus tax per seat per month, billed annually. Usage is billed as you go at API rates, an annual commitment is required, and the minimum is 20 seats. Usage limits apply, and Anthropic can change the price and plans at its discretion.